A ticket-monitoring agent takes a screenshot just as the venue's site opens a queue page in a second tab. Your executor returns the image and the updated tab list, yet no word of the new tab reaches Claude in that result.

The cause is how the browser use tool (`browser_toolset_20260801`) renders tab state. The API attaches its `Tab Context` footer to a result's text. When a result has no `text` block and reports no download event, nothing is rendered or remembered for it, even if a `browser_state` block (your tab inventory) is present. The tab context then appears on the next result that carries both text and a `browser_state` block.

To deliver the change immediately, put a short text block next to the image and the `browser_state` block:

```json
{ "type": "text", "text": "Screenshot captured." }
```